**How does my Go code talk to a running session?**

*I started a Managed Agents session and have its ID. I expected a method that takes a prompt string, but can't find one. What do I call?*

Input reaches a Claude Managed Agents (beta) session as events. In the Go SDK the method is `client.Beta.Sessions.Events.Send`, which takes a context, the session ID and `anthropic.BetaSessionEventSendParams`. The `Events` field of that struct is a slice, `[]anthropic.BetaManagedAgentsEventParamsUnion`, so even a single event goes inside a slice. Each element is a union in which you set the variant you want, such as `OfUserMessage`:

```go
_, err = client.Beta.Sessions.Events.Send(ctx, session.ID, anthropic.BetaSessionEventSendParams{
    Events: []anthropic.BetaManagedAgentsEventParamsUnion{{
        OfUserMessage: &anthropic.BetaManagedAgentsUserMessageEventParams{
            Content: []anthropic.BetaManagedAgentsUserMessageEventParamsContentUnion{{
                OfText: &anthropic.BetaManagedAgentsTextBlockParam{
                    Text: "Summarize the repo README",
                },
            }},
        },
    }},
})
if err != nil {
    panic(err)
}
```